Marcus, a freelance developer, shared his Claude Code plugin with a client. The bundled server's location was typed out as a full path from his own laptop, and he wants a configuration that is not tied to one machine.

The mcp-integration skill in the plugin-dev plugin (anthropics/claude-plugins-official) recommends `${CLAUDE_PLUGIN_ROOT}` for this. In a plugin's Model Context Protocol (MCP) configuration, the skill says to use it for portable paths and for all file references, and it lists hardcoding absolute paths among the things not to do.

Marcus rewrites both the server executable and the config file argument in his `.mcp.json`, following the skill's example:

```json
{
  "database-tools": {
    "command": "${CLAUDE_PLUGIN_ROOT}/servers/db-server",
    "args": ["--config", "${CLAUDE_PLUGIN_ROOT}/config.json"],
    "env": {
      "DB_URL": "${DB_URL}"
    }
  }
}
```

The same variable appears as the last item on the skill's configuration checklist.